Every Monday, a bootcamp instructor named Deshawn posts a starter request for his students, who copy it from chat and paste it into Claude Code on their phones. Half of them lose the last line when copying.

He can put the request inside a link. In a `https://claude.ai/code/new` link, the `q` parameter supplies the text for the prompt box on the new-session page of the Claude mobile app. The alias `prompt` is accepted as well, so these two links fill in the same text:

```text
https://claude.ai/code/new?q=Explain%20the%20test%20setup
https://claude.ai/code/new?prompt=Explain%20the%20test%20setup
```

Deshawn URL-encodes the text and writes spaces as `%20`, not `+`. A student who taps either link finds the words in the box, ready to review and send.